Adding a new public helper usually means also writing a program that can be run against a real backend. That program calls nothing outside the public API, takes credentials and configuration from the environment, and leaves out both workarounds and debug output. A program meeting those conditions is what the contributor guide `CLAUDE.md`, in Anthropic's `anthropic-sdk-rust` repository, calls an example.